**Voice mode, cloud sessions or claude.ai connectors missing in Claude Code**

A user who sets `ANTHROPIC_BASE_URL` on their own and still finds no voice mode, no claude.ai connectors and no cloud sessions should look at how they signed in. Starting with Claude Code 2.1.359 (January 5, 2027), all three stayed off for one kind of sign-in even with that variable set by the user. The sign-in that has this effect is the Enterprise Admin Console sign-in.